Two lower-priced models in the current Claude lineup share a 1M-token context, a 128K synchronous output limit, and a Claude API effort default of `medium`. Prices from $0.10 input and $0.50 output per million tokens, adaptive thinking, and knowledge through Jun 2026 describe Claude Haiku 5.5. Rates of $2 input and $10 output, always-on adaptive thinking, and an Oct 2026 cutoff belong to Claude Sonnet 5.6. Adaptive thinking means the model chooses how much to think.